**The queue that kept only the function call**

A bike-share maintenance agent on `claude-opus-5` asks for tools to check dock sensors and open repair tickets. Each tool runs as a background job, so the developer saves the tool name and arguments to a queue and rebuilds the conversation later with the result. The reasoning that came with the call is thrown away.

That reasoning arrives from the Claude API in thinking blocks, which carry the thinking Claude does before it answers. During a tool loop, the back-and-forth in which Claude calls a tool and the application returns the result, storing these blocks and sending them back is required. The job record must hold the thinking blocks along with the tool call, and the follow-up request must include them. Outside a tool loop, returning the blocks is recommended rather than required.